Some Claude API keys are not tied to one workspace, so the client has to state the workspace itself. With the Anthropic Java SDK, that means going through the client builder: load credentials with `.fromEnv()`, then add a header whose value is the `wrkspc_...` id, then call `.build()`. The header to add through `putHeader` is `anthropic-workspace-id`.

```java
AnthropicClient client = AnthropicOkHttpClient.builder()
    .fromEnv()
    .putHeader("anthropic-workspace-id", "wrkspc_...")
    .build();
```